**Q: We don't have Fusion connected. My understanding is that an estimator can still fill in the claude-for-manufacturing geometry estimate manually and the quote will proceed. Correct?**

Yes. The contract requires the geometry estimate to be hand-authorable. Where Fusion, the CAD backend the contract names, is not connected, an estimator can type the feature list from the drawing into the same shape. The hours step in the `quote-build` skill then runs on that typed estimate exactly as it would on a generated one.

This requirement shapes the fields. Every model-only field may be null, and the required core is limited to what a person reading a print can fill in.